Roughly one cheap-model call per case buys a structured verdict on every item in a large Claude API eval. The calls are isolated from one another, use a tight audit prompt, and have their verdicts aggregated afterward. The approach suits sets beyond a few hundred items, and it should be offered explicitly with an estimated price before it is run. It is known as the per-case LLM auditor, Tier 3 of the case-set audit.